# Worked Example: From Test Cases to One Average Score

Suppose a code generation prompt is evaluated on three test cases in Python, using the structure from Claude Academy's Claude with Amazon Bedrock course. A grader takes model output and returns measurable feedback as an objective quality signal. Here the scale is the typical one, where 1 is poor and 10 is high quality.

Two course functions do the underlying work. `run_prompt(test_case)` produces the output, and `grade_by_model(test_case, output)` is the model grader, which has an AI model evaluate that output and returns parsed JSON containing "score" and "reasoning".

```python
from statistics import mean

def run_test_case(test_case):
    output = run_prompt(test_case)
    model_grade = grade_by_model(test_case, output)
    score = model_grade["score"]
    reasoning = model_grade["reasoning"]

    return {
        "output": output,
        "test_case": test_case,
        "score": score,
        "reasoning": reasoning
    }

def run_eval(dataset):
    results = []

    for test_case in dataset:
        result = run_test_case(test_case)
        results.append(result)

    average_score = mean([result["score"] for result in results])
    print(f"Average score: {average_score}")

    return results
```

For each case, `run_test_case` generates the output first and grades it second. The returned dict keeps the output, the test case, the score and the grader's reasoning together.

Assume, for illustration, that the three cases score 7, 8 and 9. `run_eval` appends three dicts to `results`, computes `mean([7, 8, 9])`, and prints `Average score: 8`. That number is the overall performance metric, a concrete value to track as the prompt changes over time.

One caution applies when reading it: model graders can be somewhat inconsistent. The course treats them as a starting point for systematic measurement and improvement of prompts.